Personal preferences for Claude Code that teammates do not share need a place apart from the team's checked-in CLAUDE.md project context file. The recommended place is `.claude.local.md`, with an entry for it in `.gitignore`:

```
.claude.local.md
```

The recommendation is one of the tips that Claude is told to give users by the claude-md-improver skill, which ships in the CLAUDE.md Management plugin in Anthropic's claude-plugins-official repository.